**Q: I'd like a skills-related field added to the MCP registry schema. The Skills Over MCP group can approve that, right?**

No. Registry schema decisions are out of scope for the Skills Over MCP Working Group. In the Model Context Protocol (MCP) community, ownership of that schema belongs to the Registry WG.

What the skills group can do is contribute requirements. It coordinates with the Registry WG on skills discovery, skills distribution, and registry schema changes, so a need that arises from agent skills (rich, structured instructions for agent workflows) can be passed along as a requirement. The decision about your field would rest with the Registry WG as the schema's owner.